**Q: Reviewing a pull request. Our service calls Claude Haiku 4.5 with Converse on Amazon Bedrock, and the author set the model to `claude-haiku-4-5-20251001`. Approve?**

Ask for a change first. That string is the model's ID on the Claude API. Converse runs on Amazon Bedrock's `bedrock-runtime` endpoint, as does InvokeModel, and that endpoint takes Bedrock-style model IDs. The value should be:

```
global.anthropic.claude-haiku-4-5-20251001-v1:0
```

The mix-up is easy to make because the Bedrock-style ID contains the Claude API ID, with `global.anthropic.` in front of it and `-v1:0` after it. Check that both additions are present. The shorter `anthropic.claude-haiku-4-5` is a different ID as well: it is listed for Amazon Bedrock, not for `bedrock-runtime`.